**Brand safety practices in Anthropic's Enterprise AI Transformation Guide for Retail**

Anthropic's Enterprise AI Transformation Guide for Retail says AI-generated content such as product descriptions, marketing and social media should align with a retailer's brand voice, values and quality standards. It lists four best practices: establish approval workflows for customer-facing AI outputs, define brand voice guidelines and examples for AI training, monitor for off-brand content or messaging inconsistencies, and implement quality scoring for AI-generated content.